**`/status` in Claude Code says `configured to send to` our collector, yet nothing from that session arrives. Doesn't that row confirm delivery?**

No. The **Telemetry** row in `/status` keeps showing `configured to send to` even when the collector turns the data away.

A likely cause is a session that doesn't use the connection (the provider or gateway) set in your Enterprise Admin Console. Some such sessions still send to your OpenTelemetry collector, but they have no inference token to reuse. If your collector requires a token, it refuses their data. Check at the collector itself that the data arrives.

To give these sessions a credential, set an **OTLP headers helper script** and install it on each computer. It runs only on a computer that accepts your organization's commands.